Matching Claude Tag cost rows to people means looking them up by Slack user ID, because the rows carry identifiers like `U0123ABCDEF` rather than claude.ai user IDs. A report also has to handle a row with no ID at all, since null marks spend that wasn't attributed to anyone. In responses from the Claude Enterprise Analytics API's beta cost endpoint, grouped by `claude_tag_user_id`, this value is found in `group.claude_tag_user_id`.